# How to publish a performance framework as a skill in Claude Cowork

These steps produce `/manager-review`, a skill (a reusable process invoked by its slash name) that each people manager runs to write reviews.

1. **Look at the starting point, if you have it.** The Human Resources plugin includes `/performance-review`, which structures a review and comes with three templates: a self-assessment, a manager review and calibration prep. Skip this step if your admin manages plugins and this one isn't available yet, since the remaining steps work without it.

2. **Collect the cycle documents.** Drag four files into a single folder on your machine, such as `People/perf-cycle`: the performance framework, the rating definitions, the review template and the cycle instructions you send managers.

3. **Grant access.** In the Claude desktop app, give Claude access to that folder. Claude reads the documents from it, and the finished skill file is written back to the same place.

4. **Send the prompt.**

```text
Help me build a /manager-review skill for our managers. The skill should walk a manager through gathering input, scoring against our competencies, and drafting the review in our template. It should quote our rating definitions verbatim and never invent criteria that aren't in the framework.
```

5. **Revise the first version.** Treat it as a starting point. Tell Claude what to change, for instance how the rating language is quoted or how the template gets filled in, and then save the updated skill:

```text
Edit the /manager-review skill with my feedback.
```

6. **Share it.** The skill now carries your framework, rating language and template. Once teammates have it, every people manager follows the same process, and calibration compares reviews written against the same bar.